`OTEL_RESOURCE_ATTRIBUTES` is the environment variable that attributes Claude Code usage to an organization's own cost centers and departments. For example:

```
OTEL_RESOURCE_ATTRIBUTES=department=engineering,cost_center=eng-123
```

Claude Code adds these tags to every OpenTelemetry metric and event it exports, which makes it possible to filter and aggregate by them. The metrics arrive with those custom attributes in Google Cloud Monitoring, or in other monitoring solutions such as Grafana or Splunk.